**Decision guide: is Seqera's Nextflow plugin relevant to a task?**

Someone browsing plugins in the Claude marketplace can compare a job against the Nextflow plugin's listing by asking four questions.

1. **Does the job concern a Nextflow pipeline?** The plugin is described as being for Nextflow pipelines, so this is the first thing to check.

2. **Is the activity one of the five that the listing names?** Creating a pipeline matches "build", and moving one matches "migrate". Checking that a pipeline works falls under "test", while tracking down a fault in it falls under "debug". Executing the pipeline corresponds to "run".

3. **Does the work involve nf-core, Wave or Nextflow Platform?** These are the three names that the plugin's description gives as what the pipeline work is done with.

4. **Who is behind the plugin?** Seqera made it, and the Claude marketplace marks it "Anthropic verified". The maker credit and the verification label are separate items: the first names Seqera and the second names Anthropic.

As an example, a developer who needs to find out why a Nextflow pipeline fails and then execute it again has a job covering two of the listed activities, debugging and running. The listing for the plugin is at https://claude.com/marketplace/plugins/nextflow.